**Q: Claude Managed Agents: base URL, version header, client options?**

A: The API base for Claude Managed Agents is `https://api.anthropic.com/v1`, and calls carry the version header:

```bash
-H "anthropic-version: 2023-06-01"
```

Many examples also append `?beta=true` to the URL. For clients, there are two surfaces. One is the `ant` command-line tool, which can be installed through Homebrew, from a release binary, or with `go install`:

```bash
brew install anthropics/tap/ant
```

The other is curl or an SDK. SDKs exist for seven languages: Python, TypeScript, Java, Go, C#, Ruby and PHP. A Console UI at platform.claude.com is available as well.